Some Rust programs need to set the Claude API key directly in code, or send requests to another address such as a gateway. The beta Anthropic Rust SDK handles both through a builder: start with `ClientBuilder::from_env()`, chain `.api_key(...)` or `.base_url(...)` as needed, and finish with `.build()?`.

```rust
let client = ClientBuilder::from_env()
    .api_key("my-anthropic-api-key")
    .base_url("https://gateway.example.com")
    .build()?;
```